Switching off MCP tool search for a Claude Desktop on 3P provider that has no custom base URL is done on the device, in Claude Code managed settings. The change carries a risk: introducing new managed settings can replace the policy that Claude Desktop applies, sandbox included. The "Add a key to Claude Code managed settings" procedure is the one to follow for that reason. The entry belongs in the `env` block, where the variable `ENABLE_TOOL_SEARCH` gets the value `false`.